An equity analyst automating her filing reviews has two questions: how will one run's findings reach the next, and who checks that the work is finished? Act 3 of Anthropic's Research Desk workshop (anthropics/cwc-workshops) has a stub for each. On the first, the workshop teaches that memory in Claude Managed Agents is a mounted resource with instructions. TODO 5, in `src/lib/analysis.ts`, attaches the shared memory store when an analyst session is created, as a `memory_store` resource with `read_write` access and mount instructions. On the second, it teaches outcomes: she describes what "done" means, supplies a rubric, and lets the platform grade. TODO 6, in `src/lib/sessions.ts`, implements that as the `user.define_outcome` kickoff event.